A paralegal must prepare a paper for a committee to approve equity grants without gathering, and she wonders how the first lines should read.

The `/written-consent` skill in the corporate-legal plugin of Anthropic's claude-for-legal repository gives a template for a unanimous written consent. It opens with a title, a date and a statement of who is acting and under what authority:

```
UNANIMOUS WRITTEN CONSENT
[OF THE BOARD OF DIRECTORS / OF THE [COMMITTEE NAME]]
OF [COMPANY NAME]

[Date]

The undersigned, constituting all of the members of the
[Board of Directors / [Committee]] of [Company Name], a [State] [corporation /
limited liability company] (the "Company"), hereby adopt the following
resolutions by written consent pursuant to [Section X of the [State] General
Corporation Law / applicable operating agreement], in lieu of a meeting:
```

The signers are all members of the board or committee, and the authority cited is either the relevant section of the state's General Corporation Law or the applicable operating agreement. The skill tells Claude to adapt this wording to the company's house format.